To pull a name and an email address from a sales email, a developer describes those two fields and includes the description in the Claude API request. A JSON schema works for this, and so does a type written in the developer's own programming language. The answer comes back inside the response's text content block as JSON containing those fields. This mechanism is JSON outputs, part of structured outputs on Claude Platform.